A systems integrator reviewing a client's run log wants to know how the morning numbers pick up that factory's own settings and rates. In the Claude for Manufacturing plugin, the `daily-production-report` skill tells Claude to find the plant setup first, using a shared script:

```
python3 -I <this skill's folder>/../../shared/scripts/plant_setup.py find
```

The command is run from the task's own folder, and the skill says never to `cd` into the plugin. Claude is then to do the script's `setup_page_first` step, read the plant profile at `profile_path`, and read any rate at `rates_path`, following `../../shared/replies.md`.

The profile supplies several of the report's inputs, including the optional `OEE thresholds` line (for overall equipment effectiveness) and the optional floor layout section.